Chunks of 50, sent one after another, are how an on-chain upload to Tres Finance is handled once it exceeds 100 wallets. When the calls return, the user sees how many wallets succeeded and which failed, along with each `issueType` and `errorMessage` found in the `validationResults` of the `updateBatchInternalAccounts` response. Claude offers a retry limited to the failed wallets. The TRES Finance plugin for Claude Code sets these instructions in its `tres-wallets-upload` skill.